**Which app `source.client` describes, by frame**

`source.client` names a kind of app, and the frame type determines which app it refers to in Inference hooks, a Claude Enterprise-only feature.

| Frame | App described |
| --- | --- |
| Prompt frame | Normally the one that sent the user's latest message |
| Tool call frame | Normally the one that sent the user's latest message |
| File frame | The one that uploaded the file |

For scripts and scheduled runs, the value can be `null` or absent.